Proxy settings returned by a bootstrap server have no effect on Claude Desktop on 3P, and the Admin Console has no place to enter them. An administrator who needs a fixed HTTP proxy or a proxy auto-config (PAC) file must deliver the value through an MDM (mobile device management) profile or write it in the local configuration file. This restriction, called MDM only, covers the fixed-proxy key `egressProxyUrl` and the PAC key `egressProxyPacUrl`.